**Between-case variance and the hillclimb `PairedDelta`**

Test cases in an eval differ in difficulty, and that spread can hide a real improvement. Consider an illustrative metric scored out of 10, where each number is already the mean over a case's repetitions (reps):

| Case | Reference | Variant | Difference |
|---|---|---|---|
| hard | 2.0 | 3.0 | 1.0 |
| medium | 5.0 | 5.8 | 0.8 |
| easy | 8.0 | 9.2 | 1.2 |

Read down either score column and the values are widely scattered. Read the last column and they cluster near 1.0. The scatter comes from the cases themselves, and subtracting within a case removes it.

Hillclimb eval reports (state schema v2) capture this with two types. A `SplitScore` is one variant's score with an optional confidence interval (CI), computed without pairing. A `PairedDelta` compares a variant with a reference case by case:

```ts
{
  mean:  number,
  ci_lo: number, ci_hi: number,
  n:     number,
  significant: boolean,
}
```

The order of operations matters. Reps are averaged inside each case first, and the reference's rep mean is subtracted from the variant's. `mean` is the average of those per-case differences (1.0 in the table), and `ci_lo` and `ci_hi` bound a Wald CI taken over the same differences. A case counts only if both variants have it, and `n` reports how many qualified, which is 3 here. `significant` is true when the interval does not contain zero.

Because between-case variance cancels, the paired comparison has more power than setting two `SplitScore` intervals side by side. Those two intervals may overlap while the paired delta is clearly different from zero.